A connection to `api.pagespool.com` is made by a component called Pagespool for OpenSCAD. It is one of two items that come with a Claude marketplace plugin for getting STL or 3MF files of parts described in words, and the other item is `3d-print-designer`. The plugin that bundles the pair is 3D Print Designer.